Delegation, Description, Discernment and Diligence are four connected skills for collaborating productively with AI. The Claude Academy course "AI Fluency for pK–12 educators" introduces them in its opening part, pairs them into a Description-Discernment loop and a Delegation-Diligence loop, and brings all of them together on a real task at the end. Taken as a set, these competencies are called the 4D Framework of AI Fluency.